**Ruby, Claude tool runner: one mandatory parameter, one optional with a fixed set of values. How?**

Declare both in a subclass of `Anthropic::BaseModel`, which the Anthropic Ruby SDK uses for a tool's typed input schema. Each line starts with `required` or `optional`, followed by the field name as a symbol, its type, and a `doc:` string describing it. To limit a field to listed values, give it the type `Anthropic::InputSchema::EnumOf[...]`.

```ruby
class GetWeatherInput < Anthropic::BaseModel
  required :location, String, doc: "The city and state, e.g. San Francisco, CA"
  optional :unit, Anthropic::InputSchema::EnumOf["celsius", "fahrenheit"],
           doc: "Temperature unit"
end
```

Attach it by writing `input_schema GetWeatherInput` inside your `Anthropic::BaseTool` subclass. The tool runner, the helper that executes Claude's tool calls for you, is in beta.